**Spotting people left behind in powerful groups after a transfer**

Staff change teams, and a Claude Enterprise group with sensitive roles can keep a member it should have lost. To catch this with the Admin API, record `role_ids` alongside `id` and `name` for every listed group, which shows where the sensitive roles are. Walk all pages of `GET /v1/organizations/rbac_groups/{rbac_group_id}/members` and compare emails with the roster in your identity provider. Stale members go via `DELETE /v1/organizations/rbac_groups/{rbac_group_id}/members/{user_id}`, unless the group is a `scim` group, where the identity provider is the place to fix it. Together these steps form a group membership audit.